**What is "Chat and Cowork unified", and is it related to the project-less rows in my usage report?**

Chat and Cowork unified brings Cowork's features into claude.ai chat, and yes, it can be related. In Claude usage and cost reports by project (beta, header `analytics-usage-cost-2026-08-24`), some sessions can produce usage that has no project assigned when it occurs. A chat in Chat and Cowork unified is one example, and a Cowork session started on claude.ai is another.

Usage from before a session was added to a project can be unassigned as well. Such usage stays in the rows with no project unless it's from before December 15, 2026 (UTC), in which case a later calculation can place it under a project.